**Q: Where do I find the value for `organization_id` in the Anthropic Terraform provider? I assume every provider block needs it, whatever the platform.**

A: Only some blocks need it. `organization_id` is required when `platform` is `anthropic`, the default, and it isn't allowed on any other platform. The value is the UUID of the organization to manage, which the Claude Console settings show and which `ant auth status` also shows. The provider stops if your credentials belong to another organization, unless you set `organization_id` to `unchecked` to skip the check.

```terraform
provider "anthropic" {
  organization_id = "00000000-0000-0000-0000-000000000000"
}
```